**`suppressOriginalPrompt` in Claude Code hooks**

`suppressOriginalPrompt` is an output field for Claude Code's `UserPromptSubmit` hook, which runs when a prompt is submitted and can reject it. By default, the block message the user sees ends with `Original prompt:` followed by the submitted text. Printing JSON with the field set to `true` inside `hookSpecificOutput` leaves that text out. It works whether the hook blocks with `decision: "block"` or by exiting 2. The prompt can still appear in local files such as the session transcript and prompt history.

```json
{
  "decision": "block",
  "reason": "Explanation for decision",
  "hookSpecificOutput": {
    "hookEventName": "UserPromptSubmit",
    "suppressOriginalPrompt": true
  }
}
```